**Q: If I skip the report-depth question during Claude for Manufacturing setup, I'll just get short summaries by default, won't I?**

It works the other way: deferring the question means `full`. The plugin's onboarding interview asks one optional question about how NCRs (nonconformance reports) and 8Ds (root-cause write-ups) should be laid out: "When I write up an NCR or an 8D, do you want the summary first with the detail behind it, or the full detail straight away?" The answer is recorded as either `summary-first` or `full`. To get the summary on top with the detail behind it, you have to choose `summary-first`. The question belongs to group 5, which also covers plant vocabulary.